Looking for a particular job inside Zoom's Team Chat tutorial sample means knowing which file does it. Webhook signature verification is in `utils/validation.js`, token generation in `utils/zoom-chatbot-auth.js`, and API helper functions in `utils/zoom-api.js`. Webhook events are handled in `routes/zoom-webhookHandler.js`, and the OAuth flow is in `routes/oauth-routes.js`. The Express app itself is `server.js`, EJS templates sit in `views/`, and `.env.example` holds the environment variables. This is the project structure of chatbot-nodejs-quickstart.